A nightly data pipeline agent on Claude Fable 5.2 is often found in the morning waiting for permission. The engineer added "feel free to act more independently" to the system prompt. The prompt also still says "stop and review at the first error".

Telling the model to act more freely is too vague. The engineer should list the routine steps that Claude Fable 5.2 can take without approval, for example rerunning a failed import or writing to a scratch table. The validation steps need a check as well: a condition such as "stop and review at the first error" can block autonomous work, so stopping conditions that aren't needed should be removed or narrowed.

For risky or irreversible actions, such as dropping a production table, the engineer keeps a confirmation step of their own.